A sales manager would like to hand off his follow-up work after a trade show, but one worry stops him: a half-right email going out to a prospect under his name, or a file elsewhere on his laptop being altered without his noticing.

Claude Cowork lets him delegate while staying in control. Claude's actions show up in the sidebar, so he can see what is being done. He can interrupt and redirect at any point, for example if the drafts take the wrong tone. Claude also asks for his approval before anything consequential, such as sending an email, posting a message or changing a file outside the working folder, which is the folder he gave Cowork for the task. He describes the follow-up job, watches the sidebar when he likes, and decides on each approval request.